**Q: I want a different classifier model for Auto mode in Claude Desktop on 3P, so I set `autoModeClassifierModel` to Claude Opus 5.5. Good move?**

That setting won't do anything. Three models are off the table for `autoModeClassifierModel`: Claude Opus 5, Claude Sonnet 5.5, and Claude Opus 5.5. When the ID names one of them, Claude Code ignores it and picks the model for its built-in Auto mode safety check as though you had never set the key. That check uses Claude Sonnet 5 by default, and some sessions use a different model. Choose another Anthropic model your provider serves, such as Claude Sonnet 5, using the provider's ID. Once the built-in check ends for all organizations, Claude Desktop 19.9903.1 or later gives the key no effect.